# Choosing an SDK class for receiving file uploads from Claude

Suppose your remote MCP server already works as a Claude connector, and you want one of its tools to accept a user's file. Claude delivers files through File Uploads and Downloads (`io.modelcontextprotocol/files`), an experimental MCP extension that can still change in breaking ways. On the first call, the tool returns an *upload request*, an `input_required` result that tells Claude where to send the bytes. The server class that you choose decides whether that request reaches Claude intact.

| Language | Option | Verdict for uploads |
|---|---|---|
| TypeScript | Low-level `Server` in `@modelcontextprotocol/server` 2.4.0, served with `createMcpHandler` | Use it. Anthropic ran its TypeScript sample on this version. |
| Python | Low-level `Server` in `mcp` 2.3.0 | Use it. Anthropic ran its Python sample on this version. |
| Python | `MCPServer` in `mcp` 2.3.0 | Avoid it. |
| Python | `FastMCP` in `fastmcp` 4.0.10 | Avoid it. |

The two options to avoid fail in the same way. When a tool returns the upload request as a dictionary, they convert it to an ordinary result, and Claude sends no file. `MCPServer` ships in the same `mcp` 2.3.0 package as the class that works, so check the import as well as the version:

```python
from mcp.server.lowlevel import Server
```

After you pick a language, plan for the work that the sample does not do. Both samples handle four jobs: they advertise the extension, require sign-in, read what a call declares, and answer the first call of an upload. Your other tools are absent, and so is the handling of empty files. The checks of the user's permissions, the quota, the file type, and the file size are also yours to write.